An advisor call leaves two blocks in the assistant's `content` on the Claude Messages API: `server_tool_use` first and `advisor_tool_result` second. The advisor tool is in beta and lets the executor model working on a task consult an advisor model. The first block looks like this:

```json
{"type": "server_tool_use", "id": "srvtoolu_abc123", "name": "advisor", "input": {}}
```

Its `input` never contains anything, so it gives the executor no channel for sending the advisor a question or other data. The server constructs the advisor's view from the transcript.